An IT administrator has restricted her company's Claude Console organization to approved IP addresses. A colleague now wants a third-party research app's Claude usage charged to the company, and she assumes the app's traffic will follow the same restrictions.

It won't. With linked billing, the beta feature that connects a Claude Console organization to an app so that Anthropic bills the organization directly, the app runs Claude in its own organization. Only the billing goes to the linked one. Settings in her organization, such as IP allowlists, encryption keys, and data retention (including zero data retention), don't apply to those requests.

The connection changes how the usage is billed and nothing more. The terms and data arrangements that apply to the company's use of Claude in the app stay as they were, so she should weigh those before an Admin or Billing member approves the link.